**Worked example: turning a pitch deck template into a skill**

Suppose an analyst has a company PowerPoint template and wants a reusable skill based on it. The analyst has the financial-analysis vertical plugin from Anthropic's GitHub repository anthropics/financial-services, which includes the ppt-template slash command. That command, defined in `plugins/vertical-plugins/financial-analysis/commands/ppt-template.md`, exists to create a self-contained PPT template skill from a template file that the user provides.

The analyst starts the command with the path to a .potx file. Under the command's instructions, Claude loads the ppt-template-creator skill and then gathers two more things. One is the company or template name, and the analyst gives the company's name, which Claude is to use in naming the skill. The other is the primary use cases, and the analyst answers that the template is mainly for pitch decks. Board materials or client presentations would fit as well, since the command lists all three as examples.

Next comes the workflow itself. The instructions have Claude examine three aspects of the template's structure: layouts, placeholders and dimensions. From that analysis Claude is to generate a skill directory with these contents:

```
assets/
SKILL.md
```

An example presentation is then created as a validation step, and packaging comes after it in the list of tasks. The run ends when Claude delivers the packaged skill to the analyst, who now holds a reusable skill built from the company's own template.